After typing a skill's name in the Claude Code terminal, you can tell whether a guard hook did its job on the skill's load-time shell commands. A command that slipped through because its hook failed or timed out is announced with a `Ran anyway in /<name>` line. A command that the hook stopped is announced with a `Not run in /<name>` line. Both report on hooks for the `PreSkillShellCommand` event, which needs Claude Code v2.1.332 or later.